**Q: When the review-reputation skill in Anthropic's Small Business plugin groups my feedback into themes, I get customers' exact wording rather than Claude's summary, yes?**

Yes. The skill tells Claude to back each theme with verbatim customer quotes, each tagged with where it came from, such as Gmail or Zoho Desk. Under a theme like "Slow shipping," its gotchas file shows this:

> "Package was 10 days late and support never responded." — [Zoho Desk]

Paraphrasing and summarizing are ruled out because the owner needs to see the customers' actual words instead of Claude's interpretation, and the file says paraphrase destroys the report's credibility.